An HR systems owner tells in-house counsel that the licensed resume screening tool has been reworked by the company's engineers, going well past adjusting its settings. Counsel wonders whether the company's entry in its EU AI Act register still holds. The `/ai-inventory` skill, in the ai-governance-legal plugin of Anthropic's claude-for-legal repository, has a guardrail for this: flag substantial modification. Whenever an AI system is modified beyond configuration, Claude is told to prompt the user to re-run `/ai-inventory classify`.

The reason is that modification can change role, meaning the organization's position for that system, such as deployer or provider. For a record with the ID `sys-001`, counsel would run:

```
/ai-inventory classify sys-001
```

The walk-through updates `role`, `tier`, `role_basis` and `tier_basis` on the existing record.